**Forgot the connectors when you submitted the app?**

An OAuth app for signing in with Claude (beta) that's already under review may still accept connectors. Switch to your default workspace in the Claude Console, open the app's **Settings** tab, and look under **Connectors** for **Submit for review**, which might be available. Connectors sent that way go into the app's open review. Afterward, don't treat the app's approval as covering them: Anthropic may approve the app and not a connector, so read each connector's status individually.